While writing a helper for Anthropic's Rust SDK, Rafael starts typing out every field of a response by hand. He then realizes that his copy will fall behind when the API gains a field.

Most of the anthropic-sdk-rust repository is generated from the OpenAPI spec, and its `CLAUDE.md` prefers generated types to hand-written copies. Where the language generates constants, they are used instead of string literals. The file also prefers code that passes through what it doesn't handle, because such code needs no complete list of generated fields, variants or names.

If Rafael does keep a list, it may need a tripwire test, which compares a hand-written list with the generated type it was derived from. That test is needed only where a missed member would cause a bug, such as a new field dropped quietly.